**I'm putting together a budget for our department and saw $20 a seat for Claude Enterprise. I'm assuming usage gets charged on top of that. Correct?**

Correct. Claude Enterprise costs $20 per seat per month, billed annually, and usage is billed separately at standard API rates. Your budget needs both lines. The plan also has a 20-seat minimum, so at that size the seat fees come to $400 a month, or $4,800 a year, before any usage. Anthropic prices its FedRAMP High offering, Claude for Government, differently: it is prepaid usage in fixed increments with a hard not-to-exceed cap, no per-seat fee, and no seat minimum. Claude Enterprise itself is not FedRAMP authorized today.